**Two model names, a single safety document to read**

A team that uses Claude Fable 5.1 in one project and, as a verified organization, Claude Mythos 5.1 in another can read one document for the safety background of both. The two names refer to the same model, with Claude Mythos 5.1 restricted to organizations that Anthropic has verified through its verification programs. Their safety evaluations and deployment decisions are published together in the Claude Fable 5.1 and Claude Mythos 5.1 system card, located at https://www.anthropic.com/claude-fable-5-1-mythos-5-1-system-card.